The mockups coming back to Hana, a product manager, have inconsistent buttons and a missing brand font. She suspects her prompts and keeps rewording them, with little change. A developer then mentions that the repository the team imported from holds three half-finished button styles and no font definitions.

That explains the symptom. Claude Design, the feature that creates designs and prototypes through a chat with Claude, can import a design system, which is a brand's colors, typography and component patterns. The import is only as good as its source: a messy codebase or an incomplete file will show up in the output.

The remedy belongs upstream of the prompt. Hana's team should tidy the code or finish the file so that the design system is complete, with styles, fonts and components included. To sync the design system, they use `/design-sync` from Claude Code.